Kwame, a student reading open-source code for a course on parsers, is puzzled by one case. If text ends in the middle of a bare word, how can a program tell an unfinished value from nonsense? He looks at the partial JSON parser vendored in the Anthropic SDK for TypeScript, in `src/_vendor/partial-json-parser`.

A local change to `parser.ts` handles this. A literal, meaning a fixed JSON word such as `null`, may be cut off by the end of the text, leaving something like `nul`. The parser recognizes that fragment with `LITERALS` and `isTruncatedLiteral`, and drops it. It does not complete the word.

The condition is narrow: the word has to be a literal cut off by the end of the text. Any other unknown word is rejected, since an unknown word outside a string marks the text as something other than truncated JSON.